**Directory rank**

Directory rank is a topline metric (beta) in the developer portal that gives a server's position among published Claude directory servers, highest first. The ranking is by the number of distinct Claude accounts that sent the server any MCP message in the last 30 days. Every message counts, including `initialize` and `tools/list`, and accounts whose connection attempt never finished authenticating are included. That population is broader than the one counted by the Used a tool card, which requires a tool call.